**When an MCP request can only run as a task but the client lacks support**

A Model Context Protocol server may have no way to serve a request except by handing back a task through `CreateTaskResult`. If the client did not declare the Tasks extension, the server MUST fail the request and name the missing extension in the error:

```json
"data": {"requiredCapabilities": {"extensions": {"io.modelcontextprotocol/tasks": {}}}}
```

The code for this error is `-32021`, Missing Required Client Capability. The example wording of the error message is not normative. This behavior comes from SEP-2663 (created 2026-04-27), which yields to the current MCP specification.